**Q: Writing out transports and `McpClient` builders feels like a lot of wiring for a Spring Boot project. Is there a more Spring-like way to get an MCP client in Java?**

Yes, Spring AI has an MCP Client Boot Starter, an alternative to constructing a Model Context Protocol (MCP) client manually with `McpClient`. Create a new boot starter application and add this Maven dependency:

```xml
<dependency>
    <groupId>org.springframework.ai</groupId>
    <artifactId>spring-ai-starter-mcp-client</artifactId>
</dependency>
```

Check the artifact name: `spring-ai-starter-mcp-client` is the client starter, while `spring-ai-starter-mcp-server` is the one for building a server. Both have the groupId `org.springframework.ai`.

Next, set the property `spring.ai.mcp.client.stdio.servers-configuration` to point at a `claude_desktop_config.json` file. When the application starts, auto-configuration creates the MCP clients from that file.